A new hire on a sales-analytics team has a webhook from Zoom in hand and sees a server address in it. She uses that address for every connection she opens, and no audio ever arrives.

Zoom RTMS uses two WebSockets, and their URLs come from different places, as the partner-built Zoom plugin's RTMS connection architecture reference in anthropics/knowledge-work-plugins explains. The signaling WebSocket, which handles authentication and session control, takes its URL from `server_urls` in the webhook payload. The media WebSocket, which carries audio, video, transcript, chat and screen share data, takes its URL from the signaling handshake response, in `media_server.server_urls.all`.

The order follows from that. She connects to the address in `server_urls`, completes the signaling handshake, reads `media_server.server_urls.all` from the response, and opens the media WebSocket at that second address.